**Matching a symptom to a prompting fix**

A small change produces a rewritten file, or arrives with unrequested fixes and surplus test files: ask for targeted edits and task-scoped changes. One tool call per turn calls for batching independent calls. An idle lead agent should keep working while subagents run. Early stops and needless permission requests call for finishing the whole task. Client-side compaction summaries that drop constraints, decisions, or exact details need instructions on what to preserve. Missed chart detail calls for crop and zoom tools. Dense prose, under-structured chat replies, and unmarked quotations in summaries also deserve checking. All are known behaviors of Claude Fable 5.1.